# The Client ID Metadata Documents flow in MCP

Servers and clients in the Model Context Protocol (MCP) often meet with no pre-existing relationship. OAuth Client ID Metadata Documents address this by making the client identifier an HTTPS URL that leads to a JSON description of the client. In MCP authorization version 2026-07-28, the flow involves the user, the MCP client, the authorization server, the client's metadata URL and the MCP server.

It begins when the user starts a connection to an MCP server. The client sends an authorization request carrying its metadata URL and a redirect address:

```
client_id=https://app.example.com/oauth/client-metadata.json
redirect_uri=http://localhost:3000/callback
```

The authorization server prompts for credentials and authenticates the user. Noticing that the `client_id` is formatted as a URL, it retrieves the document with a GET request and runs its checks: the document's `client_id` matches the URL, the `redirect_uri` is in the allowed list, and the structure is valid. A fourth check is optional, namely whether a trust policy allows the domain.

Two outcomes are possible. On success, the user sees a consent page that shows the `client_name` from the document. Once the user approves, the authorization server delivers an authorization code through the `redirect_uri`. The client trades that code for an access token, presenting the same URL as its `client_id`, and then includes the token with its MCP requests to the MCP server.

On failure, the user receives an error response from the authorization server with `error=invalid_client` or `error=invalid_request`, and the consent and token steps do not take place.